**Using AWS credentials to remove a finished Message Batch**

An AWS access key ID, a secret access key, a session token, a Region and a workspace ID are the inputs, along with the batch ID, for removing a Message Batch on Claude Platform on AWS. The batch has to be done processing, or be canceled first if it's in progress. curl's `--aws-sigv4` flag provides SigV4 signing for `aws-external-anthropic`, which gives this Delete a Message Batch call:

```bash
curl https://aws-external-anthropic.$AWS_REGION.api.aws/v1/messages/batches/$MESSAGE_BATCH_ID \
    -X DELETE -H 'anthropic-version: 2026-10-21' \
    --aws-sigv4 "aws:amz:$AWS_REGION:aws-external-anthropic" \
    --user "$AWS_ACCESS_KEY_ID:$AWS_SECRET_ACCESS_KEY" \
    -H "x-amz-security-token: $AWS_SESSION_TOKEN" \
    -H "anthropic-workspace-id: $ANTHROPIC_AWS_WORKSPACE_ID"
```